# Questions from a finance partner about Claude API spend

An engineering lead answered these questions while reviewing the changes of October 7, 2026. The team runs one service on Claude Sonnet 5.5 and another on Claude Haiku 4.5.

**"I heard cached tokens are half price. Can I halve the caching line?"**
Only part of it. The cut applied to prompt cache reads on Claude Sonnet 5.5, which went from $0.20 USD to $0.10 USD per million tokens. A month with 400 million cache read tokens on that model costs $40 for those reads instead of $80. Cache writes and all other prices were unchanged.

**"Can I use 0.05x as our cache read multiplier everywhere?"**
No. The move from 0.1x to 0.05x of the base input price was for Claude Sonnet 5.5. The price of a cache read differs by model, so each model needs its own row.

**"Will token volume stay flat if the other service moves to Claude Haiku 5.5?"**
Expect it to change. The tokenizer in Claude Haiku 5.5 (`claude-haiku-5-5`) produces more tokens for the same text, so counts measured on Claude Haiku 4.5 need to be redone.

**"Why consider the move at all?"**
Anthropic launched it as its most capable model tuned for high-volume and latency-sensitive work, and it has a 1M token context window and 128k max output tokens. Engineering time belongs in the estimate, since code written for Claude Haiku 4.5 can break on it.

**"Does a Claude subscription contribute anything?"**
From that date, Claude Max, Ultra, and Team plans included monthly API credits, which subscribers claim.